Before letting the sales operations team run unattended tasks, administrator Kwame wants to know whether his per-tool rules for the CRM server would be thrown away. He forbade one tool outright and required confirmation for another.

His rules survive in Claude Desktop on 3P. In the **Skip all approvals** permission mode (Claude Desktop 20.3155.0 or later), Claude acts in a task without asking and without review by a safety classifier, but the `toolPolicy` of a managed MCP server, which holds the per-tool rules, still counts. A tool that Kwame set to `"blocked"` stays blocked. A tool that he set to `"ask"` still brings up a prompt.

Two other kinds of tool also keep prompting in this mode: a tool that the user set to **Always ask**, and a built-in connector's write tool that has no policy entry.